"Can we just invite the data bot into our channel?" a marketing coordinator asks the head of analytics, who is unsure whether that should need anyone's approval.

Anthropic's data team says it should. Its Slack analytics agent is built on Claude Tag, which queries the warehouse as a service account, not as the person asking, and there is no per-user row-level security. Adding Claude Tag to a channel therefore amounts to giving every member of that channel read access to whatever the agent can query.

The team's August 13, 2026 article advises treating channel membership as an access grant, and it describes how Anthropic made that explicit with two rules. A member of the data team is the one who adds Claude to a channel, and the data team owns the list of channels that Claude is in.